**I remember that Claude for M365 puts trimmed pieces of long chats in `claude-office-snipped-results`. Does it still?**

Current versions don't. They store only the time of the last sign-out or account switch in that database, and no conversation content. The parts of a conversation that were moved out of Claude's working context are now kept in memory and, for a saved conversation, with that conversation.

What you remember applies to earlier versions of the add-in, which also kept those parts in `claude-office-snipped-results`. The parts can include document content. The database is scoped to the device profile and not to the individual user, so anyone who reaches the same store shares whatever earlier versions left there.